Grace has deployed settings so that engineers at her healthcare scheduling startup can reach the LLM gateway with their work logins. Before announcing it, she wants proof that a session is using a person's company account. Her only test so far is asking a colleague whether it seems to work.

Claude Code has a direct check for company-account sign-in, the feature in v2.1.347 or later that the `inferenceIdpOidc` setting turns on. Grace has one developer sign in, which in a terminal means running `claude`, running `/login` if the sign-in screen doesn't appear, pressing Enter, and finishing in the browser.

The developer then runs:

```
/status
```

In the output, they look for the `Gateway sign-in` line. When the sign-in has worked, that line names the developer's account.